Hard-allowlisting Anthropic's IP ranges, meaning that an MCP server blocks every address outside them, is a product decision according to the abuse-protection reference of the `build-mcp-app` skill in Anthropic's `mcp-server-dev` plugin. Such a block locks out Claude Desktop, Claude Code and every other MCP host. The reference advises using the CIDR ranges to tier rate limits rather than to gate access, unless serving claude.ai only is an explicit goal.